**What the check status messages mean in self-hosted Managed Agents risk detection**

Risk detection on a self-hosted Claude Managed Agents server reviews sessions in runs called checks. A check runs daily, and you can start one with **Run check**. The console page reports problems through a few messages, each pointing to a different cause.

"Last check couldn't start" means that the server's own setup stopped the check. One example is `inference.provider` being set to `gateway`. The reason is written to the server log. The wording depends on history: when an earlier check has completed, the page displays **Failed** instead. In that case, the label's tooltip can tell you that the setup stopped the check, which again sends you to the log.

"Failed" or "Last check didn't finish" is otherwise handled by retrying, either with **Run check** or by waiting for the next check. A server shutdown during a check is one cause of failure. After a second failure, look for `call failed` in the server log, where `status` holds the inference provider's answer. Verify that the server's inference credential can call `claude-haiku-5-5` and that you meet the provider's requirements.

"Risk detection limit reached" refers to the daily spend limit, which resets at 12:00 AM UTC. **Couldn't check any sessions** can also appear. After the reset, click **Run check** or let the daily check run. An administrator can select fewer agents to stay under the limit.

A check that never finishes can be the result of a crash. When the server crashes mid-check, that check blocks new ones and clears 20 hours after its start. Toggling risk detection off and on doesn't help, and in the meantime the log can show `waits for an open run`.